Clay, as offered in the Claude marketplace, draws on three of Clay's own resources: its contact databases, its enrichment providers and its AI agents. According to the listing, users apply these to research target accounts, to surface verified, enriched contact info, and to draft personalized outreach. All three tasks take place within Claude.